"Confirm you can reach <service> and list 1-2 items; don't start the task" is the kind of message to send a Claude Managed Agents session before its real kickoff, whenever the job depends on MCP servers, credentials or locked-down hosts. Without external dependencies it is unnecessary. Verifying this cheap probe turn exposes faults that otherwise wait for first use: wrong credentials, and blocked hosts reached only from the sandbox at run time. An MCP server host blocked by `limited` networking surfaces earlier, as a 400 from `sessions.create()`.